Two new hires on a data team both try to talk to Claude Code in the terminal on their first morning, and each gets a different refusal. They ask Hana, who runs onboarding, whether the fix is the same.

It isn't. The first sees `Voice mode needs a Claude.ai account`. Claude Code voice dictation shows this when it can't find a usable claude.ai sign-in, either when `/voice` runs or when a recording starts. Running `/login` to sign in again addresses it.

The second sees `Voice mode is disabled by your organization's policy`. Here an administrator policy for the organization turns voice dictation off. Hana sends this person to the organization administrator, who can confirm whether voice dictation is available for the organization.